A developer building a museum audio-guide app logs every reply from Claude. His first parser treats the reply as one plain string, and he also wants to record token counts and the reason each reply ended.

A Messages API response is a structured object with all of that information:

```json
{
  "id": "msg_01XFDUDYJgAACzvnptvVoYEL",
  "type": "message",
  "role": "assistant",
  "content": [
    {
      "type": "text",
      "text": "Hello!"
    }
  ],
  "model": "claude-opus-5-6",
  "stop_reason": "end_turn",
  "stop_sequence": null,
  "usage": {
    "input_tokens": 12,
    "output_tokens": 6
  }
}
```

The words Claude wrote sit in `content`, an array of blocks, so the parser should read the `text` field of blocks whose `type` is `"text"`. Token counts come from `usage`, which has `input_tokens` and `output_tokens`. The reason the reply ended is in `stop_reason`, here `"end_turn"`, alongside `stop_sequence`. He can log `id` to identify the message and `model` to record which model answered.